Upgrading to a newer model release without re-engineering an entire prompt architecture depends on stable performance from one version to the next. A data integration company found that stability in Claude, together with the ability to pick the right tools and sequence complex operations, and behavior consistent enough that its team never had to "fight" the model for a desired result. These were among Matillion's grounds for choosing Claude. Anthropic's case study reports them as Matillion's findings and does not specify which Claude versions were involved.